`anthropic.BetaManagedAgentsModelConfigParams` is the beta struct in the Go SDK that names the model for a Claude Managed Agents agent. Its `ID` field takes the model identifier, for example `"claude-opus-5-6"`. The struct is assigned to `Model` in `anthropic.BetaAgentNewParams`, at the same level as `Name`, `MCPServers` and `Tools`.

```go
params := anthropic.BetaAgentNewParams{
    Name:  "GitHub Assistant",
    Model: anthropic.BetaManagedAgentsModelConfigParams{ID: "claude-opus-5-6"},
}
agent, err := client.Beta.Agents.New(ctx, params)
```

The model is set on the agent object; a session can override it for that session only with the `agent_with_overrides` form of `agent`.